**A link that anyone can forward**

During a security review, Dana notices that her firm's invoicing tool hands the assistant a web link where the user enters payment details. She copies the link into a message to a coworker, who opens it on another laptop, and the page accepts his input without asking who he is.

The link comes from URL mode elicitation in the Model Context Protocol (MCP), which lets a server send users to an external URL for sensitive interactions that must not pass through the MCP client. It is the right mode for payment credentials, but it carries a phishing risk: an attacker can send the returned URL to a victim.

The 2026-07-28 MCP specification therefore says the MCP server MUST verify the identity of the user who opens the URL before accepting information. Dana's fix request is an identity check that runs before the page takes any input.